**MCP tunnel activity types**

`tunnel_created` and `tunnel_archived` are Claude Compliance API activity types for an MCP (Model Context Protocol) tunnel being created or archived. `tunnel_certificate_added` and `tunnel_certificate_revoked` mean that an inner-TLS CA certificate was added to a tunnel or revoked from it. `tunnel_token_minted` and `tunnel_token_revoked` cover the creation and revocation of an access token for MCP tunnels. `tunnel_token_revealed` means that a tunnel's Cloudflare connector secret was revealed to the caller. Each is a value for `activity_types[]` on `GET /v1/compliance/activities`.

```
GET /v1/compliance/activities?activity_types[]=tunnel_created&activity_types[]=tunnel_archived
```